Stops can be lifted and sandboxes replaced in the OpenShell policy reference for Claude Managed Agents if part of one log is lost. Stops, breaker counts and the list of sandboxes created by agentpolicy have no separate home; they are read back from the audit log. The openshell-policy ARCHITECTURE.md argues for moving them into a small dedicated store that refuses to proceed when it is missing, which would also make rotation possible for that audit log, known as the ledger.